Hobbyists chatting with a 3D-printing assistant ask it to fix a failed print, and it goes straight to inspecting files with no opening remark, then stays quiet. The same agent also runs overnight batches that nobody watches.

Claude Fable 5.2 sometimes writes little user-facing text during long runs of tool calls, and it might make its first call without saying what it plans. Frequent updates matter most in interactive settings, so the chat mode is the one to fix.

First confirm that the client receives updates, which arrive as `thinking` blocks that are empty at the default `thinking.display` of `"omitted"`. Then, where a human is directly in the loop, Anthropic suggests system prompt text that begins:

```text
Before you start, say in a line what you're about to do; brief updates while you work help the user follow along.
```

The full text, which also requests a closing recap, raised output tokens per task by roughly 20 percent in Anthropic's coding tasks.